**Saving only the text loses the advisor blocks**

A chat loop that copies just the reply text into its history is incomplete once a second model has been consulted through the Claude API's beta advisor tool. The next request's `messages` must contain the previous response in full, and that includes every block of type `advisor_tool_result`, the block that reports a consultation. In Python, the object to append is the whole `response.content`:

```python
response = client.beta.messages.create(
    betas=["advisor-tool-2026-03-01"],
    messages=messages,
    # model, tools, ...
)
messages.append({"role": "assistant", "content": response.content})
```